On Monday, an engineer at a hotel chain moved the guest-messaging agent to a newer Claude model with a direct API call. By Wednesday the agent was back on the old model, shortly after a colleague ran `terraform apply`.

The agent is a Claude Managed Agents (beta) agent managed with the Terraform provider. Its resource still named the old model, so the next `terraform apply` changed the model back.

For the upgrade to last, the new `model` object has to go in the agent's Terraform resource. That object holds the new model's ID and each setting the team chose, such as `effort` for the effort level, `inference_geo` for where inference runs, or `speed` set to `"fast"` on a model that supports fast mode. Settings omitted from the object are reset when the model changes.